During review of an admin tool for a brewery's production-planning agent, a teammate notices that every helper passes the outer object's ID right after `ctx`. That habit is correct for half of the calls.

Claude Managed Agents nests some objects: a credential lives in a vault, and a resource such as a mounted repository belongs to a session. In the Go SDK, `Vaults.Credentials.New` and `Sessions.Resources.List` take the parent's ID positionally. The two `Update` methods take the child's ID there and move the parent's ID into the params.

| Call under `client.Beta` | Positional ID | Parent ID in params |
|---|---|---|
| `Vaults.Credentials.New` | `vault.ID` | not used |
| `Sessions.Resources.List` | `session.ID` | not used |
| `Vaults.Credentials.Update` | `credential.ID` | `VaultID` |
| `Sessions.Resources.Update` | the resource's ID | `SessionID` |

```go
_, err = client.Beta.Sessions.Resources.Update(ctx, repoResourceID, anthropic.BetaSessionResourceUpdateParams{
    SessionID:          session.ID,
    AuthorizationToken: "ghp_your_new_github_token",
})
```

The `repoResourceID` comes from the `List` result, for example `listed.Data[0].ID`.